When a Deal Desk run halts and displays Allow and Deny buttons, it is waiting for a person to decide on a gated tool call. The choice goes to `app/api/confirm/[id]/route.ts`, where TODO 6 of Anthropic's Claude Managed Agents workshop has participants call `client.beta.sessions.events.send()` with a `user.tool_confirmation` event to settle it. Such pauses come from tools configured with the permission policy called `always_ask`.